`next_page` is a field in the response of the Claude API's List RBAC Group Members endpoint (beta, Claude Enterprise organizations only). Its value is a string or null. The string is a token that the caller passes as the `page` query parameter in the subsequent request to retrieve the next page of data. An example value looks like this:

```json
"next_page": "eyJjdXJzb3IiOiAicmJhY19ncm91cF8wMSJ9"
```